**Preparing a build environment for Claude in Rust**

Rust 1.94.1 is the oldest toolchain version that works for this setup, and a Rust toolchain alone is not enough. The machine also needs a C compiler, which the default TLS library depends on, and the application needs the tokio async runtime, which the default HTTP client depends on. Together these make up the prerequisites of the Anthropic SDK for Rust, the public beta `anthropic` crate for calling the Claude API.